**Q: I'm building two things: a backend that calls the Claude API and an MCP server that Claude calls. Anthropic has two IP lists. Which goes with which?**

Ask who opens the connection. Your backend opens a connection to the Claude API, so it uses Anthropic's inbound addresses. That list also applies when your network connects to Claude Console or claude.ai.

With the MCP server, Anthropic opens the connection when it sends a tool call, so the outbound addresses apply. Your firewall sees those tool calls as incoming traffic.

The labels can look backwards because they describe direction from Anthropic's point of view: outbound traffic leaves Anthropic for your systems, and inbound traffic reaches Anthropic from your network. On Claude Platform on AWS or Claude Models on Google Cloud (Anthropic managed), API requests go to the cloud provider's endpoint instead.